A trade-study table can look completely normal and still confidently recommend the most expensive design. This happens when cost, a lower-is-better criterion, is scored so the higher number wins; the cells fill, the totals compute and the ranking stays consistent, with nothing in the math flagging a problem. The cause is not doubt about the right direction but a convention typed backward into a spreadsheet cell and never rechecked. Comparing the stated direction with what was computed is the only thing that exposes the error, according to the trade-study-report skill in Anthropic's Claude for Manufacturing plugin.